A developer maintains a TypeScript budgeting tool whose functions are already described in JSON Schema. She wants Claude to call them automatically, and she would rather not add the Zod library to the project just to describe them a second time.

The Anthropic TypeScript SDK offers `betaTool()` for this case. It defines type-safe tools without Zod for the tool runner, the beta helper that runs tools when Claude calls them. The helper accepts `name`, `description`, a JSON Schema `inputSchema` and a `run` function:

```typescript
import { betaTool } from "@anthropic-ai/sdk/helpers/beta/json-schema";

const calculateSumTool = betaTool({
  name: "calculate_sum",
  description: "Add two numbers together",
  inputSchema: {
    type: "object",
    properties: {
      a: { type: "number", description: "First number" },
      b: { type: "number", description: "Second number" }
    },
    required: ["a", "b"]
  },
  run: async (input) => {
    return String(input.a + input.b);
  }
});
```

With `betaTool()`, Claude's input is not validated at runtime, so any checks she needs belong inside `run`.